**Q: Is `anthropic-version` optional on Anthropic's Compliance API? I usually treat version headers as something to add later.**

It isn't optional. The Compliance API, which gives Claude Enterprise and Claude Console customers programmatic access to their organization's Activity Feed, requires the `anthropic-version` header on every request to an endpoint under `/v1/compliance/*`. The value has to be an available API version, such as `2026-10-21`.

This cURL call fetches the most recent activity event, using a key that has the `read:compliance_activities` scope:

```bash
curl --fail-with-body -sS \
  "https://api.anthropic.com/v1/compliance/activities?limit=1" \
  -H "x-api-key: $ANTHROPIC_COMPLIANCE_ACCESS_KEY" \
  -H "anthropic-version: 2026-10-21"
```

Put the header in your client's defaults from the first commit, so that no request goes out without it.